**Broken well-known endpoints on an MCP server in Claude Code**

*Our MCP server's standard OAuth endpoints throw errors. Can I just tell Claude Code where the metadata lives?*

Yes. Add `authServerMetadataUrl` to the `oauth` object of that server's entry in `.mcp.json`, and Claude Code skips its default discovery chain and uses the URL you give:

```json
{
  "mcpServers": {
    "my-server": {
      "type": "http",
      "url": "https://mcp.example.com/mcp",
      "oauth": {
        "authServerMetadataUrl": "https://auth.example.com/.well-known/openid-configuration"
      }
    }
  }
}
```

The same setting works when you want discovery routed through an internal proxy. Two details matter: the URL has to start with `https://`, and the `scopes_supported` list in that metadata replaces whatever scopes the upstream server advertises.